A regulatory affairs specialist has just typed in her trial's statistical assumptions and wants to know what is about to happen with them before anything runs. The clinical-trial-protocol skill in Anthropic's anthropics/healthcare repository tells Claude to show a notice before it runs the sample size calculator. Headed "Calculating Sample Size", the message says a statistical power calculation is running with her parameters and lists what it will do:

```
• Calculate the required sample size per arm
• Adjust for expected dropout rate
• Generate detailed assumptions for the statistical section
• Save results to waypoints/02_sample_size_calculation.json
```

The notice ends by asking her to wait while the calculation completes. From it she learns what the step produces and which file will hold the results.